**The content endpoint for project documents**

`GET /v1/compliance/apps/projects/documents/{document_id}` is the Claude API compliance endpoint that fetches the text of a project document. It is the sibling of `GET /v1/compliance/apps/projects/documents/{document_id}/metadata`, and the two paths differ only in the `/metadata` suffix. The version with the suffix describes the document but omits its content, so any caller that wants the actual words has to use the shorter path.